The Carta listing on the Claude marketplace names nine tools for its integration with Claude. In the order listed, they are:

```
welcome
discover
fetch
list_contexts
set_context
list_accounts
get_current_user
cap_table_chart
cap_table_healthcheck
```

Two of the names, `cap_table_chart` and `cap_table_healthcheck`, begin with `cap_table`, a reference to the capitalization table that records a company's equity ownership. The listing is at claude.com/marketplace/plugins/carta.